**Checking the link before announcing it**

Grace has just saved the BigQuery credential for her school district's enrollment data and wants proof that it works before telling the principals. Two messages to Claude Tag, the product that responds to `@Claude` in channels, test its BigQuery connector.

She picks a channel where the connector is on, starts a new thread, and asks:

```text
@Claude what can you access from this channel?
```

BigQuery appears in the list once the connector is live. Next she confirms that a query really runs, filling in a table from a dataset that was granted to Claude's service account:

```text
@Claude how many rows are in <dataset>.<table>?
```

The new thread matters because new threads pick up the connector on their own. In an existing thread, Grace would have to ask Claude to use BigQuery by name.